Classification results from Claude can take the form of a list of name-and-score pairs. In a tool's input schema, that list is a required array called `categories`, and both fields of each entry are required: `name` as a string and `score` as a number whose description gives the range 0.0 to 1.0. The Claude Cookbook recipe on extracting structured JSON with tool use (April 3, 2024) defines this shape in Python for its `print_classification` tool. The `categories` property looks like this:

```python
"categories": {
    "type": "array",
    "items": {
        "type": "object",
        "properties": {
            "name": {"type": "string", "description": "The category name."},
            "score": {
                "type": "number",
                "description": "The classification score for the category, ranging from 0.0 to 1.0.",
            },
        },
        "required": ["name", "score"],
    },
}
```